A video-processing startup runs some workers of its own next to the standard install, using a credential that an engineer created by hand. The team upgrades the server chart regularly, yet that credential's expiry date never moves.

The Helm charts for self-hosted Claude Managed Agents renew only their own environment key, the credential that polling processes use with the server. A key created by hand for your own workers has to be replaced with the admin CLI, `cma-server-admin`, found at the top of the release archive. Replacement has three stages:

1. Create a new key for the same environment with `mint-key`.
2. Move the workers to it by setting `ANTHROPIC_ENVIRONMENT_KEY` and restarting each polling process.
3. Revoke the old key with `revoke-key` once no worker uses it.

The order matters, because a worker using a revoked key gets a `401` error and gives up its session.